A state code passed as `ca` to the C# Model Context Protocol (MCP) weather server reaches the National Weather Service API as `/alerts/active/area/CA`, because `ToUpperInvariant()` is applied to the value while the path is built. The tool responsible for this lookup of active alerts is `GetAlerts`. It uses an `HttpClient` based at `https://api.weather.gov` and the server's JSON helper extension `ReadJsonDocumentAsync`.

```csharp
[McpServerTool, Description("Get weather alerts for a US state code.")]
public static async Task<string> GetAlerts(
    HttpClient client,
    [Description("The US state code to get alerts for.")] string state)
{
    using var jsonDocument = await client.ReadJsonDocumentAsync($"/alerts/active/area/{state.ToUpperInvariant()}");
    // ...
}
```